**`if message["content"]`: dropping emptied turns**

`if message["content"]` is the final filter in Anthropic's Python example for keeping recent turns after threshold compaction, a beta Claude API feature that summarizes older context. It runs after `thinking` and `redacted_thinking` blocks have been stripped from assistant turns, and it removes any turn whose content list ended up empty. Turns that still have text or tool blocks pass through, and those blocks are not altered.

```python
preserved_messages = [
    message for message in preserved_messages if message["content"]
]
```